**The prefix check and async results**

Preserved thinking, which the Claude Messages API supports with async tools, comes with a prefix check on the conversation. Running results and late results from async calls pass it, because they are new content placed at the end of the conversation. Certain edits to earlier content can still fail the check. What happens after a failure isn't uniform: the outcome depends on the model.